Diego, an operations manager, drafted his leave note as "Out next week, ask Claude." He plans to pin it in the Slack channel he shares with Claude Tag (Claude in Slack) so that Claude can field questions. That note leaves Claude little to answer from.

A handoff message for time away should cover four things:

- who is covering for him
- where each piece of work stands
- what to point people at
- what holds until he is back

For Diego, that means naming Aiko as cover, saying the vendor renewal is waiting on a quote, mentioning the shipping checklist pinned in the channel, and asking that the warehouse schedule stay untouched. He posts it as one message, pins it, and tells Claude to answer from it. Teammates who tag `@Claude` get answers drawn from that message, the channel's history, and channel memory.